`unrestricted` networking in Claude Managed Agents (beta) is appropriate in one case: the agent must reach sites that cannot be listed in advance. A cloud environment in this mode calls for precautions. Keep secrets and sensitive files out of the sandbox, and give the agent only the credentials its task needs. Also consider setting the `bash` tool's permission policy to `always_ask` or `auto` and watching the session's events.